To begin asking Claude plain-language questions about an organization's adoption, spend, seats, connectors, or skills, an Enterprise plan user starts from the left sidebar in Claude. The item to choose there is Analytics, provided the user has access, which comes with visibility of the All activity view. The remaining step is to select the tab named Analytics Chat.